**Profile-level EFS buckets and the one-organization rule**

A profile-level bucket is one that an end customer holds and that a platform sets on the customer's user profile, in Enterprise Frontier Safeguards (EFS, beta) on Claude Models on Google Cloud (Google managed). It receives that end customer's Safety Cases, the reports that appear when automated review finds possible misuse. Google Cloud projects can hold EFS buckets for only one organization each, and for that rule the bucket is counted as belonging to the platform that set it, even though the end customer is its holder.